Sometimes a Claude artifact should reach one named person rather than whoever holds a link. "Anyone with the link" doesn't tie access to an individual, so Claude offers another route: access that applies only to the person you name, who must sign in with the address you entered and then gets the access level you chose. This is inviting people by email, available in beta on Pro, Max, Ultra, Team, and Enterprise plans.